# Worked example: Claude Tag DMs and billing on a Team plan

An organization on the Team plan has connected Claude Tag to its Slack workspace and left the access toggle, **Restrict to your organization**, at its default of off. Priya has connected a Claude account in the organization. Marco is in the Slack workspace but has no Claude account.

## With the toggle off

Both people can use Claude, because the off state admits anyone in the connected workspace, with or without a Claude account. Enterprise has the same default under a differently labeled toggle.

| Conversation | Result |
| :- | :- |
| Priya sends Claude a one-to-one DM | It runs on Priya's own account |
| Marco sends Claude a one-to-one DM | It can bill to the organization |
| Priya uses Claude in a group DM | The work bills to the organization |
| Marco addresses Claude in a channel where it has been added | He is allowed to use it |

The first and third rows differ even though Priya is the sender in both. A one-to-one DM from a member with a connected account is a separate surface that uses that member's account, while group DM work goes to the organization.

## After an Owner turns the toggle on

Only Slack users with a Claude account in the organization can now use Claude. Priya qualifies and Marco doesn't. Because the toggle applies to channels and DMs alike, Marco loses both ways of sending requests. The Owner has one exception to consider: on the Team plan, the toggle doesn't always require sign-in in Slack Connect channels.